From her terminal, Priyanka has already scripted an access rule that gives a test pipeline developer-level tokens. Now she wants a second rule whose tokens can administer the whole organization, and she wonders whether the same script will do.

In a Claude API federation rule, which mints access tokens for an external OIDC identity, the `oauth_scope` field holds the space-separated OAuth scopes granted on each minted token. What Priyanka can put there depends on how she is authenticated. With an OAuth token, she can set and manage rules whose scope is `workspace:developer` or `workspace:inference`:

```json
{"oauth_scope": "workspace:developer"}
```

Other scopes, `org:admin` among them, may need a Console session. Her OAuth token must itself carry `org:admin` to call `POST /v1/organizations/federation_rules`, but that does not guarantee that she can create a rule granting `org:admin` with it.